Picture a developer who has written several good utilities for an automated assistant and chained them in a fixed order. One utility regularly uncovers something surprising, yet the assistant moves on to the next scheduled step anyway. He wonders whether others have hit this wall.

Greptile, which builds AI code review agents, had the same problem before adopting the Claude Agent SDK. Its team had built specialized investigative tools for grabbing codebase context, finding semantically similar functions, retrieving git history, and more. The weak point was the orchestration layer, the part that decides which tool runs next. It forced the tools into a rigid flowchart. Each step revealed new information, but the system was locked into a predetermined sequence and could not act on its discoveries. Greptile concluded that it needed an orchestration layer as intelligent as its tooling.